A travel itinerary planner runs on Claude Sonnet 5.6, and its developer wants to read Anthropic's in-depth write-up of that model. She looks for a document with only "Sonnet 5.6" in the title and finds nothing in Anthropic's list.

The document she needs covers two models. A system card is Anthropic's detailed documentation of a Claude model, and Claude Sonnet 5.6 shares its card with Claude Opus 5.6. The title is Claude Opus 5.6 and Sonnet 5.6 System Card, and the address is https://www.anthropic.com/document/claude-opus-5-6-sonnet-5-6-system-card. The path includes a `/document/` segment, and Opus is named before Sonnet. If the planner later sends some trips to Claude Opus 5.6, the same card is the reference for that model too.